**Request and parsing steps inside `moderate_message_with_definitions`**

`moderate_message_with_definitions` finishes with the Python code below, where `client` is the Claude API SDK client and `assessment_prompt` is the moderation prompt. Haiku is chosen for lower cost.

```python
response = client.messages.create(
    model="claude-haiku-4-5-20251001",
    max_tokens=200,
    messages=[{"role": "user", "content": assessment_prompt}],
)

text_block = next(block for block in response.content if block.type == "text")
assessment = json.loads(text_block.text)

contains_violation = assessment["violation"]
violated_categories = assessment.get("categories", []) if contains_violation else []
explanation = assessment.get("explanation") if contains_violation else None

return contains_violation, violated_categories, explanation
```

The prompt travels as a single user message. Without a violation, the last two return values are `[]` and `None`.